An on-call engineer named Tomasz is paged about a log-analysis agent that went quiet with no answer and no new tool call. The agent runs in a Claude Managed Agents session on Amazon Bedrock (beta API), and he suspects a network fault.

The session's history, read with the List Events endpoint `GET /anthropic/v1/sessions/{session_id}/events`, shows something else: a `session.error` event whose `error` is a `BetaManagedAgentsCompactionLimitReachedErrorObject`. Compaction is the summarization of a session's context. This error means the context was compacted the maximum number of times in a row while the model produced neither a message nor a tool call, so the turn was stopped. A failed request is not the cause. Tomasz drops the network theory and gives this error object its own branch in the alert rules, apart from request failures.